Brainstorming, summarizing a meeting and analyzing strategy each have a dedicated tool for creating a Zoom whiteboard from Claude. A brainstorming board comes from `create_a_whiteboard_for_brainstorming`, a meeting summary board from `create_a_whiteboard_for_meeting_summary`, and a strategy analysis board from `create_a_whiteboard_for_strategy_analysis`. These three purpose-specific tools belong to Zoom Whiteboard for Claude, a plugin listed in the Claude marketplace.